Twice this week, a garden planning app on the Claude API has put shade plants in the sunniest bed. Its developer has been rewording the prompt at random and can't tell whether Claude reasoned about the layout at all.

Two checks on the response settle that. She looks for `thinking` blocks in `content`, and she reads `usage.output_tokens_details.thinking_tokens`. A block may have no text, since many models default to a `display` of `"omitted"`.

To see where Claude misread the prompt, she sends the same request again with `display` set to `"summarized"`:

```json
{"thinking": {"type": "adaptive", "display": "summarized"}}
```

The summary of the reasoning can show which instruction went astray. Claude Opus 5.6 and Claude Sonnet 5.6 can still return an empty block with `"summarized"`, even in a response that ends normally.